A developer writing a school timetable helper stores only the visible words and the lookup request from each Claude reply. She assembles the conversation history by hand from those pieces before returning lookup results.

With thinking turned on in the Claude Messages API, for example adaptive thinking on claude-opus-5-6, the response also holds thinking blocks with Claude's reasoning. Those should go back unchanged. The way to do that in Python is to append the whole response content as the assistant message, before the tool result:

```python
messages.append({"role": "assistant", "content": response.content})
messages.append({"role": "user", "content": results})
```

Here `results` is the list of `"tool_result"` blocks produced by running the calls. The order matters: the assistant message goes first, then the results. Passing `response.content` directly avoids touching the thinking blocks, and the API returns a 400 error if they are edited or rebuilt.